**Pull request: stop rewriting `tools` in the deploy assistant**

*Problem.* Our deploy assistant calls the Claude API on Claude Opus 5.5, which has preserved thinking. Whenever a tool appeared or changed, we rebuilt the `tools` array for open conversations. Changing `tools` can invalidate existing thinking, and those requests can fail the prefix check with a 400 error.

*Change.* Tool updates now go in `tool_addition` blocks inside a system message appended after the newest user message.

1. **New tools and changed schemas** are defined inline, under the beta header `inline-tools-2026-09-15`. The rollback tool gained a `region` field this week, so it is defined this way below.
2. **Already declared tools** are offered with a `tool_reference`. Mixing both shapes in one message needs the same header.

```json
{
  "role": "system",
  "content": [
    {
      "type": "tool_addition",
      "tool": { "type": "tool_reference", "name": "tail_logs" }
    },
    {
      "type": "tool_addition",
      "tool": {
        "type": "tool_definition",
        "definition": {
          "name": "rollback",
          "description": "Roll back a service in one region.",
          "input_schema": {
            "type": "object",
            "properties": {
              "service": { "type": "string" },
              "region": { "type": "string" }
            },
            "required": ["service", "region"]
          }
        }
      }
    }
  ]
}
```

3. **MCP servers linked mid-session** through the MCP connector get their `mcp_toolset` defined in a `tool_addition` block. Those requests send `inline-tools-2026-09-15` and one MCP header, either `mcp-client-2026-09-15` or `mcp-client-2026-11-21`.

*Platform fallback.* Where `inline-tools-2026-09-15` isn't available, a newly discovered tool is appended to the end of `tools` with `defer_loading: true`, which doesn't count as a change. We then offer it by name with the beta header `mid-conversation-tool-changes-2026-07-01`.

*Reviewer note.* Each appended system message must stay untouched on later requests, because deleting or rewording it invalidates the thinking after it.